The `tres-asset-balance-validation` skill in the TRES Finance plugin for Claude Code sorts TRES wallets into four types and validates only one. A wallet is checked against DeBank if it has a `0x...` address, an EVM platform and `isExchange: false`. The skill skips exchange accounts (`isExchange: true`), non-EVM wallets such as Bitcoin, Tezos and Tron, and empty wallets that have no asset balances.